Two weeks before a merger is due to complete, the lead deal lawyer keeps getting asked what is still holding it up. The seller uploads new files at odd hours, and the client already wants a plan for the months afterward.

Three agents in the `corporate-legal` plugin of Anthropic's Claude for Legal cover this stretch. Closing Checklist Driver tracks every condition, consent, document and filing that blocks close. Integration Runbook produces a phased post-closing integration plan, with consent tracking and weekly status.

```
/corporate-legal:closing-checklist
/corporate-legal:integration-management
```

The third, Data Room Watcher, has no command because it is a scheduled agent. It monitors the VDR (virtual data room) for new uploads and posts closing checklist status on schedule. All of this is draft work for the attorney to review.